**My tool returns an object. I have to turn it into a string myself before Claude can read it, correct?**

No, the Anthropic Java SDK accepts the object directly. In the beta Messages types, `BetaToolResultBlockParam.Builder.contentAsJson(Object)` takes whatever your tool produced and passes it back to Claude as the tool's result.

A result block needs two things from you. One is the ID of the tool call that it answers, which `toolUseBlock.id()` gives you, where `toolUseBlock` is the `BetaToolUseBlock` from Claude's response. The other is the result object. Wrap the built block with `BetaContentBlockParam.ofToolResult(...)` so that it can go into a user message:

```java
BetaContentBlockParam result = BetaContentBlockParam.ofToolResult(
    BetaToolResultBlockParam.builder()
        .toolUseId(toolUseBlock.id())
        .contentAsJson(callTool(toolUseBlock))
        .build());
```

`callTool` is your own method that runs the requested tool and returns an `Object`.